**Q: After the fraud-detection crawl finishes writing a state's JSON config, how does it record that the state has been handled?**

It updates the checklist file `STATES.md`. Under `state-policy/CRAWL.md`, the loop instructions for the state Medicaid policy crawl in the fraud-detection skill of Anthropic's healthcare plugin (anthropics/healthcare), Claude flips the state's row from `[ ]` to `[x]` and fills in three things: the index URL, the PDF count and a one-line note. The example note in the instructions reads "TMHP portal, login-gated for fee schedules but manuals are public". Because each tick picks the first `[ ]` row in `STATES.md`, flipping the mark moves the loop on to another state.